**Q: I have two SessionEnd hooks in Claude Code and put a longer `timeout` on one. Does the other get the extra time too? And do I need to raise some overall limit?**

You don't have to raise anything by hand. `SessionEnd` hooks, which run when a session ends, share an overall time budget, and Claude Code lifts it automatically to the largest per-hook `timeout` found in your settings files, capped at 60 seconds. The extra time belongs only to the hook you configured, though. Your second hook, having no `timeout` of its own, stays on the 1.5-second default, so give it a `timeout` as well if it needs longer. One exception to watch: a `timeout` on a hook supplied by a plugin does not raise the overall budget.